Lena is a contractor loading a client's Claude caps into a warehouse table, and she needs to choose columns before writing any parsing code.

The data comes from List Organization Rate Limits, `GET /v1/organizations/rate_limits` in the Claude API's beta organization API. Its response has two top-level fields: `data`, an array of `BetaOrganizationRateLimit` entries with one entry per rate-limit group, and `next_page`, the pagination cursor. Each entry has five fields: `type`, `id`, `group`, `limits` and `models`. A response with placeholder values looks like this:

```json
{
  "data": [
    {
      "id": "id",
      "group": {
        "id": "id",
        "display_name": "display_name",
        "type": "model_group"
      },
      "limits": [
        {
          "type": "type",
          "value": 0
        }
      ],
      "models": [
        "string"
      ],
      "type": "rate_limit"
    }
  ],
  "next_page": "next_page"
}
```

The entry-level `type` is always `"rate_limit"`, so it cannot tell Lena's rows apart. The kind of group appears in `group.type`.